Claude Managed Agents communicates with an application through events. A developer working with a session does three things: opens a stream to follow what the session is doing, sends events to direct the agent's work, and answers the session whenever it pauses for input. Traffic runs both ways, since the application sends events to the agent and the session sends events back. The session event stream that carries this exchange is in beta.